**Generating an enum for Security posture `status` in the Compliance API. How many values, and can one status have different ratings?**

There are 13 listed values, and each has exactly one `rating`:

- `passed`: `passed`, `matches_profile`, `exceeds_baseline`, `failed_check_accepted_risk`, `attested_completed`, `attested_accepted_risk`
- `failed`: `failed`, `review`
- `not_attested`: `not_attested`, `attestation_not_enabled`
- `descriptive`: `descriptive`, `not_applicable`, `not_evaluated`

That is six, two, two and three. Leave the enum open, because more values can be added. When a control arrives with a `status` you don't recognize, count it by its `rating`. When the `rating` is also unknown, read it as not Passed. Note that `failed_check_accepted_risk` belongs in the passing group despite its name.